A cleanup script that deletes many files from Claude Platform draws on the same allowance as a service in that organization that uploads or downloads files, and list and retrieve calls draw on it too. The allowance is set per organization and is separate from the Messages API rate limits. It is the Files API rate limit, shared across all five of those operations.